**Q: How big is the Zoom Team Chat API surface, going by the Zoom plugin's inventory, and where are most of the endpoints concentrated?**

The Team Chat reference in the partner-built Zoom plugin for Claude (anthropics/knowledge-work-plugins) covers 107 endpoint operations across 69 path templates and 16 tags. A tag is a named group of related endpoints. Operations outnumber path templates because one path can take several methods, as `/chat/channels/{channelId}` does with GET, PATCH and DELETE.

Four tags are the largest:

- Chat Channels: 16 operations
- Chat Channels (Account-level): 16 operations
- Chat Messages: 15 operations
- Shared Spaces: 13 operations

The two channel tags tie for first place, followed by Chat Messages and then Shared Spaces.